A base model that is closed on the user's machine cannot be used for variant generation in the Claude for Manufacturing plugin, because nothing can fetch it from the server side. The connection to Autodesk Fusion runs only through the desktop app, issuing command-based operations against the live geometry of whichever document is open. This is how the design-space-explore skill reaches the CAD model it varies.